`image/jpeg`, `image/png`, `image/gif` and `image/webp` are the media types for the four image formats Claude vision accepts: JPEG, PNG, GIF and WebP. Animation is not supported, so only the first frame of an animated file is used. In a base64 `image` block on the Claude API, the type goes in `media_type`, as in this Python block, where `webp_data` is a base64-encoded WebP file:

```python
image_block = {
    "type": "image",
    "source": {
        "type": "base64",
        "media_type": "image/webp",
        "data": webp_data,
    },
}
```